Does the client sign its requests with the secret, or check the key's format on launch? Either habit is a warning sign when choosing how to give an agent credentials in Claude Managed Agents (beta). Signing schemes such as AWS SigV4 would run on a placeholder string and yield a signature that is invalid, while a startup format check might refuse that string. Both problems come from `environment_variable` vault credentials, which insert the real secret only as a request exits the sandbox.